`info` is the subcommand of `sra_geo_fetch.py` that gets metadata about a GEO study before anything is downloaded. The script is part of the nextflow-development skill in Anthropic's bio-research plugin.

```bash
python scripts/sra_geo_fetch.py info <GEO_ID>
```

Its output includes the study title and summary, the organism with an auto-suggested genome, the number of samples and runs, the data types (RNA-Seq, ATAC-seq, etc.), the estimated download size and a suggested nf-core pipeline.